Brad is an agent at the health insurer Curative that is based on Claude Opus and helps sell Curative's health plan to employers, mainly through brokers. It has two jobs. Brad follows up with brokers on each quote, and it helps underwriters move faster by pulling employee data out of spreadsheets that the underwriters used to scrub by hand. It is separate from Gwen, the Curative agent that negotiates provider contracts.